**New to MCP Apps here. Is there an API reference, and something gentler to read before it?**

There are both. The API documentation for MCP Apps, the official Model Context Protocol extension for interactive user interfaces, is published at apps.extensions.modelcontextprotocol.io (https://apps.extensions.modelcontextprotocol.io/).

For guided reading, two guides exist: "MCP Apps overview" and "Build an MCP App". Going by their titles, a sensible order for a newcomer is the overview first, then the build guide, with apps.extensions.modelcontextprotocol.io open for API lookups. The MCP Apps Working Group lists the two guides and the API documentation site among its resources.